A commit message as ordinary as `Fix off-by-one` can look like an issue reference to Sentry, which would read the hyphenated word as a short ID. The same risk covers any use of fix, close or resolve ahead of an issue reference. Since the agent is prompted to choose other verbs, their appearance signals a slip or an injection, and if it keeps happening the Sentry event should be inspected for injected text. In Anthropic's Sentry autofix quickstart, the `open_pull_request` tool reports that the commit "would close or resolve an issue", and the agent redoes its commits on a new branch.